The Description and Discernment lesson of Claude Academy's "AI Fluency for Creative Work" course has three learning goals. By the end, learners can describe their practice across what they make, how they make it, and how they work. They can convert those descriptions into explicit standards for evaluating work, whether that work is their own or an AI's. They can also test the standards against their own past work.